A release manager's nightly script runs Claude Code unattended and saves only its normal text output. She suspects a configuration mistake, but the saved output contains no warning of any kind.

She is reading the wrong stream. In Claude Code's non-interactive mode with text output, outside a background session, startup warnings appear on stderr, the standard error stream. Her script needs to capture stderr too, and she should read the warnings there.

Interactive sessions differ by version. Currently some permission-rule warnings, such as `⚠ Deny rule Bsh matches no tool · check for typos`, show as rows below the startup banner. Before v2.1.305, stderr was a place to look in interactive sessions as well, including for those permission-rule warnings. A teammate on an older version should therefore check stderr even when working interactively.